**The three parts of the Chameleon Control plugin, compared**

The Chameleon Control plugin for Claude, which answers questions about property managed in Chameleon Admin, contains one connector, one skill and one command. Each does a different job.

| Name | Kind | What it does |
|---|---|---|
| Chameleon Control | Connector | Connects to `ai.chameleon-smarthome.com` |
| `control` | Skill | Covers answering Chameleon questions with the connector, and connecting it |
| `/project-health` | Command | Gives a weekly health report for one Chameleon project |

Of the three, the connector is the only one listed with a network address. Its entry consists of its name and the host it reaches, `ai.chameleon-smarthome.com`.

The `control` skill is how-to guidance, and it refers directly to the connector in two ways. One part concerns use: how to answer questions about Chameleon projects, buildings, apartments, controllers, heating zones and meters by means of the Chameleon Control connector. The other part concerns setup: how to connect that connector.

Narrowest in scope is the command:

```
/project-health
```

Where the skill spans six kinds of subject, `/project-health` has one defined output, described in the marketplace listing as a "Weekly health report for one Chameleon project". Projects are thus the subject that the skill and the command have in common. The skill treats them as one topic among six for questions, and the command takes a single project as the subject of its weekly report.